**Review comments on a Claude Tag rollout plan (Enterprise plan)**

The draft below prepares a launch of Claude Tag, which is Claude working in the company's Slack channels.

> "Only people with Claude accounts will be able to tag Claude."

This is not the default. Out of the box, any person in the Slack workspace can tag Claude, with or without a Claude account, and Claude Tag responds using the team's connected tools, such as GitHub, BigQuery and Google Drive.

> "All access bundle work goes through the Owner."

That restriction applies outside Enterprise. An access bundle is a named set of connections, repository grants, domains, plugins and instructions. On Enterprise, a Claude Tag admin, meaning a member whose custom role carries the `Claude Tag Admin` permission, can manage bundles, and a channel manager can create one for their assigned channel.

> "Confirm `Enable Claude Tag in Slack` on the Slack page is on."

Please name the other switch. Enterprise needs `Enable Claude Tag` at the top of the Claude Tag admin page (`Enable Claude Tag for your organization` on the earlier admin page). Where the docs mention `Enable Claude Tag in Slack` at the top of that page, they mean this one. Launch turns it on, and so can an Owner. With it off, all mentions and direct messages receive a reply that Claude Tag has been turned off for the organization.

> "Organization prerequisites: Enterprise plan."

Add a check that the organization has no Zero Data Retention (ZDR), no customer-managed encryption keys (CMEK) and no Anthropic HIPAA configuration for Claude Code and Cowork in local mode. None of them permits Claude Tag. Where other Claude products need them, the account team can be asked about a separate organization for the pairing.